Draft and In Progress are the different statuses of two workstreams for MCP Apps, the Model Context Protocol (MCP) extension for interactive user interfaces. In the MCP Apps Working Group charter, initial version 2026-05-21, the Draft item, championed by Liad Yosef (@liady) and Ido Salomon (@idosal), addresses dynamic resource content and non-HTML hosts. The In Progress one, championed by Olivier Chafik (@ochafik), experiments with the WebMCP approach, the app tools interaction model.